**Does it need switching on first?**

Aiko, a graduate student in marine biology, uses Claude without paying. Her brother, an architect, is on the Max plan. She has heard that Claude can remember things and bring them along to tasks, and she wants to know whether she has to enable something first, or whether her plan is treated differently from his.

The default is the same for both of them. Claude's Memory feature is on by default for four plans: Free, Pro, Max, and Ultra. Neither Aiko on Free nor her brother on Max has to turn it on. The rule differs on Team and Enterprise plans, where memory is off for individual users until they turn it on. To see what has been remembered, Aiko opens Settings > Your Claude and looks under Topics.